After a refused automatic sign-up, Olga's MCP (Model Context Protocol) CLI tool prints an error and exits. She wonders whether it is allowed to try again with different settings or whether a rejection is final.

A second attempt is permitted. Her tool uses Dynamic Client Registration, which obtains OAuth client IDs without user interaction. Authorization servers that implement OpenID Connect may constrain redirect URIs according to `application_type`. Once a request is rejected, an MCP client MAY retry in either of two ways: with an adjusted `application_type`, or with redirect URIs that conform to the authorization server's requirements for the given application type.

Olga finds that her tool sent `"web"`, whereas CLI tools SHOULD use `application_type: "native"`. Retrying is optional, and clients SHOULD still surface a meaningful error on rejection. Dynamic Client Registration is deprecated as of protocol version `2026-07-28` in favor of Client ID Metadata Documents.